**Collecting verdicts without blocking anyone, and the other two Inference hooks states**

To let an AI security server see traffic and return verdicts while its denials stop nothing, a Claude Enterprise organization turns **Enforce verdicts** on and picks **Shadow mode** for **Mode**; this is the Shadow state of Inference hooks. Making denials block requests takes the same switch with a different **Mode**, either **Allow the request** or **Block the request**, and is called Enforcing. Leaving the server uncontacted, with no inspection at all, is the Off state, which is what **Enforce verdicts** being off produces.